"I clicked install and nothing happened," Dana tells her team lead. She is a junior engineer at a logistics company, a regular member of its GitHub organization, and she wants Claude to take on a run of fixes in the company's routing repository.

Dana is using Projects in Claude Code, the public beta (Pro, Max, Ultra, Team, and Enterprise plans) in which Claude coordinates related tasks as parallel threads. A project reaches a repository through the Claude GitHub App. When a GitHub organization owns the repository, only an organization owner can complete that app's install. Because Dana isn't an owner, GitHub sent the owner an install request instead. Her project can't use the routing repository until the owner approves that request, so her next step is to ask the organization owner to approve it.